A platform administrator supports teams that run Claude Code through several cloud providers. One developer reports that a request was answered by a different model, although nobody has set `--fallback-model` or `fallbackModel`, the two ways to configure a fallback model chain.

No chain is needed for this kind of switch. Claude Code can retry on another model when the provider refuses the requested one as unavailable to the account. That holds for the Anthropic API, Amazon Bedrock, Google Cloud's Agent Platform, and Microsoft Foundry. On v2.1.354 or later, it also holds for Claude Platform on AWS and Claude Models on Google Cloud (Anthropic managed).

The developer would have seen `Switched to <fallback> because <model> is not available`. The administrator can advise running `/model` to choose a usable model, or setting `CLAUDE_CODE_DISABLE_MODEL_ACCESS_FALLBACK=1` and removing any configured chain so that such requests fail.